**What must be known about an MCP tool call for a review or investigation?**

To review an action or investigate an incident, a financial institution needs certain information about the Model Context Protocol (MCP) tool call involved. Working out what that information is falls under auditability and operational control, a topic that the charter of the MCP Financial Services Interest Group (FSIG) places within the group's scope.